**Q: Google Cloud, Anthropic managed. Which URL and auth do I use to add an OpenTelemetry destination for Claude?**

Post to `claude.googleapis.com`, with your project in the path, and authenticate with a bearer token printed by `gcloud auth application-default print-access-token`. The location in the path is `global`, and the telemetry destinations route (beta) follows `claudeOrganization/invoke`:

```bash
curl https://claude.googleapis.com/v1/projects/$ANTHROPIC_GOOGLE_CLOUD_PROJECT/locations/global/claudeOrganization/invoke/v1/organizations/telemetry_destinations \
    -H 'Content-Type: application/json' \
    -H 'anthropic-version: 2026-10-21' \
    -H "Authorization: Bearer $(gcloud auth application-default print-access-token)" \
    -d '{
          "endpoint_url": "https://gateway.example.com",
          "workspaces": {
            "type": "all"
          }
        }'
```

The body registers your collector's base URL and covers every workspace of the organization. Swap in your own `https` hostname for `gateway.example.com`.